**Q: My MCP endpoint lives at `https://example.com/public/mcp`, not at the domain root. Where does the well-known metadata go?**

You have two permitted locations under the Model Context Protocol (MCP) specification, version 2026-07-28, if you serve your Protected Resource Metadata (the RFC 9728 document listing your authorization servers) at a well-known URI.

The first is based on the path of your MCP endpoint. For `https://example.com/public/mcp`, the endpoint's path follows the well-known segment:

```
https://example.com/.well-known/oauth-protected-resource/public/mcp
```

The second is the root form, with no endpoint path:

```
https://example.com/.well-known/oauth-protected-resource
```

Either works for a server. Clients that get no `resource_metadata` URL from a `WWW-Authenticate` header request the endpoint-path form first and the root form after it.